**Test from Anthropic's direction, then debug from the cluster**

Checking a new Helm deployment of a Claude Platform MCP tunnel has an outside step and, on failure, an inside step. The feature is in research preview. From outside, you have Anthropic reach an upstream MCP server through its tunneled URL, supplied in a Messages API request or a Managed Agent session. If that call does not succeed, turn to the cluster and pull logs from the `mcp-tunnel` Deployment, once for the `cloudflared` container and once for `mcp-proxy`.

```bash
kubectl -n mcp-tunnel logs deploy/mcp-tunnel -c cloudflared
kubectl -n mcp-tunnel logs deploy/mcp-tunnel -c mcp-proxy
```